Finding what already exists in Alteryx, working on workflows, and answering business data questions are each handled by a separate skill in the Alteryx plugin for Claude. That makes three skills in total on the claude.com marketplace listing: discovery belongs to alteryx-asset-discovery, workflow work belongs to alteryx-designer, and data questions go to alteryx-insights.